**Q: Writing a mock for local tests. Which parameters does Anthropic post when a Claude Managed Agents agent asks for a token?**

Mock a form-encoded `POST` to your token endpoint. With workload authorization grants (beta, by request), the signed grant JWT travels in `assertion`. Line breaks here are for readability only:

```http
POST /token HTTP/1.1
Host: auth.example.com
Content-Type: application/x-www-form-urlencoded

grant_type=urn%3Aietf%3Aparams%3Aoauth%3Agrant-type%3Ajwt-bearer
&assertion=eyJhbGciOiJFUzI1NiIs...
&resource=https%3A%2F%2Fmcp.example.com%2Fmcp
&scope=tickets%3Aread
```

The `resource` value is the one from your protected resource metadata. Include a test where it names an MCP server that the customer isn't allowed to use, because your server must check this and issue no token. Add a case without `scope` too, since that parameter might be absent.